**Mock interview: changing Claude's instructions mid-chat without losing the cache**

**Interviewer:** Your Python app has a cached system prompt on the Claude API. At turn ten the operator, meaning your app, wants shorter replies. What do you send?

**Candidate:** I leave top-level `system` untouched and append a mid-conversation system message, an entry with `"role": "system"` in `messages`. The cached prefix survives, and the instruction has operator authority.

```python
response = client.messages.create(
    model=MODEL_ID,
    max_tokens=16000,
    system=[{"type": "text", "text": STABLE_SYSTEM, "cache_control": {"type": "ephemeral"}}],
    messages=history + [
        {"role": "user", "content": user_message},
        {"role": "system", "content": "Terse mode enabled - keep responses under 40 words."},
    ],
)
```

`STABLE_SYSTEM` is the fixed prompt, marked cacheable, and `history` is the earlier turns.

**Interviewer:** Which beta header enables that?

**Candidate:** None. The Anthropic Python SDK sends it through the regular `client.messages.create`. The gate is the model, so `MODEL_ID` has to support the feature.

**Interviewer:** And if it doesn't?

**Candidate:** The API answers with a 400: `role 'system' is not supported on this model`.

**Interviewer:** Why place the instruction after the user's text rather than before it?

**Candidate:** Because a user message can't directly follow it. The system entry either ends the list or has an `assistant` turn next.

**Interviewer:** Could you put it straight after Claude's previous reply?

**Candidate:** Only if that `assistant` message ends in server-tool use. In every other case the entry before it must be a user message. It also can't be `messages[0]`.